**`org_idp_connection_updated` (Claude Compliance API activity)**

`org_idp_connection_updated` records that an identity provider connection's settings were changed. The Claude Compliance API returns it from GET `/v1/compliance/activities` with `idp_connection_id`, `display_name` (the connection's name after the change) and `action`, which names the changed setting. `action` takes one of four values: `"renamed"`, `"shown_at_sign_in_changed"`, `"sso_restricted_to_scim_directory_members_changed"` or `"unspecified"`. An excerpt for a rename:

```json
{
  "type": "org_idp_connection_updated",
  "action": "renamed",
  "idp_connection_id": "idpc_01Ab...",
  "display_name": "Main sign-in"
}
```